The connector's authorization server, meaning the component that handles a connector's login, does the work in connector sign-up with signing in with Claude (beta). After a person chooses **Continue with Claude** in the dialog box that Claude shows, this server signs the person in with Claude and creates their account. The person then goes back to Claude, where the connector is connected.